`sandbox.excludedCommands` is a Claude Code setting whose handling changed in version 2.1.282. Entries for it that come from project and local settings are ignored in either of two cases. The first is when managed settings or the `--settings` flag set `allowUnsandboxedCommands: false`. The second is when managed settings set `allowManagedDomainsOnly: true`; for this second case the value must come from managed settings.